A neighborhood app should tell residents their recycling pickup day by checking the hauler's website. The developer has sketched a single request with a single answer and needs to know what really happens in between.

With Claude Platform's browser use tool, the first exchange has four steps:

1. The app sends a Messages API request, for example to claude-opus-5-6, with `{"type": "browser_toolset_20260801"}` in `tools`.
2. The response ends with `stop_reason: "tool_use"` and carries one or more `tool_use` blocks, each naming a member tool of the toolset, such as `navigate` or `read_page`.
3. The app's executor, the part that drives the browser and produces tool results, runs those calls in order.
4. The next request returns one `tool_result` for each block, echoing `toolset_name`.

Steps 2 through 4 repeat until Claude answers in text, which is when the pickup day arrives.